**Asking a user for a single text value from an MCP server**

Suppose a Model Context Protocol (MCP) server needs the user's GitHub username and wants to receive this client result:

```json
{"action": "accept", "content": {"name": "octocat"}}
```

To get it, the server describes an object with one required string property called `name` and adds a human-readable prompt. In specification version 2026-07-28 this is a form mode elicitation, sent with the `elicitation/create` method. Form mode must not be used for passwords, API keys, access tokens or payment credentials, but a username is not categorically prohibited.

```json
{"method": "elicitation/create", "params": {"mode": "form", "message": "Please provide your GitHub username", "requestedSchema": {"type": "object", "properties": {"name": {"type": "string"}}, "required": ["name"]}}}
```